Someone attested to a control, yet the Security posture results from Claude Platform's Compliance API rate it `not_attested`. Anthropic's sample response shows this for `oauth_conditional_access`, where `status` is `not_attested` too. The response can display an attestation that is not currently in effect, so the mere presence of the object proves nothing about that. Of its fields, `attested_at`, `comment` and `attested_by` cover when, what was noted and who. The one that tells whether it is in effect, here `review_due`, is `state`.